The username `x-access-token` is part of what self-hosted Claude Managed Agents requires from a Git host that authenticates with a token. The host must accept HTTP Basic authentication in which that string is the username and the token itself is the password. A Git host that won't take a token in this form doesn't meet the server's requirement for repository tokens.